**What do entries like `(0.5×) (down)` mean in a hill-climbing results table? I assumed they compare with the previous round.**

They compare with the baseline, round 0. In the status table for a Claude eval hill-climb, the out toks (output tokens), tool calls and `$/run` cells of later rounds carry a multiplier relative to baseline, and notable shifts get an up or down marker so that trade-offs are visible. In one illustrative table, a round that set `effort=medium` moved test from 0.62 to 0.68, s/turn (seconds per turn) from 19.8 to 11.2, and `$/run` from $2.60 to `$1.40 (0.5×) (down)`. Its output tokens read `310 (0.6×) (down)` against a baseline of 480, while tool calls at `3.0 (1.0×)` against 3.1 had no marker.